**Can I still bill a linked customer after their access token expires?**

*I thought every Linked billing charge needed a live customer token. One expired, yet my back end's requests still bill that customer. Bug?*

That is the default behavior, called operator-only authentication. Your operator service account is able to bill any linked customer without presenting the customer's OAuth access token. The request names the customer's user profile (your record tied to their Claude organization) and sets `bill_to: "user_profile"` in `billing_policy`.

Since no customer token is involved, the token's expiry doesn't stop these requests. If you want only the customer's own token to bill them, operator-only authentication can be turned off. Claude Platform OAuth, which underlies this, is in beta.